"Rejoin Flow Fails" is a symptom covered in "Common Drift and Breaks", the Contact Center troubleshooting guide of the Zoom plugin for Claude. The guide names three likely causes. The deep link scheme or host may be mismatched. The rejoin URL or web relay page may not be configured. The app's lifecycle hooks or context may not be initialized. The Zoom plugin is partner-built and lives in the anthropics/knowledge-work-plugins repository.